**`!fork` on Slack Enterprise Grid**

On Slack Enterprise Grid, Claude Tag's `!fork` command, which continues a thread's conversation in a new thread, can reach beyond the current workspace. A public channel in another workspace of the same grid works as a destination when that workspace is paired to the same Claude organization. A channel shared across workspaces does not work. The usual destination rule still applies: the user and Claude both have to be members of the channel.